**Q: A feature I want says it requires a certain Claude Code version, but my package.json only shows a 0.3.x number for the TypeScript Agent SDK. How do I tell whether I have it?**

Compare the patch numbers, meaning the last part of each version. The TypeScript Agent SDK bundles a native Claude Code binary, and the SDK's version tracks the version of that binary. SDK v0.3.191, for example, bundles Claude Code v2.1.191: both end in 191.

So when an SDK feature requires a particular Claude Code version, you need the `@anthropic-ai/claude-agent-sdk` release with the same patch number or a later one. A feature that calls for Claude Code v2.1.191 needs SDK v0.3.191 or later. If your installed SDK has a lower patch number than the requirement, upgrade the SDK.